**The Enterprise Frontier Safeguards card, step by step**

The **Enterprise Frontier Safeguards** card sits on a workspace's Data retention page in the Claude Console and starts the selection of a Google Cloud Storage bucket for this beta feature. Select the card, choose your bucket under **Sealed Safety Data storage**, and save the workspace. Claude Models on Google Cloud (Anthropic managed) adds a requirement: a bucket must also be chosen under **Safety Case and Transcript storage**, or the save fails. Should the page lack that setting, contact your Anthropic account team before saving.